To restore files that a Claude Agent SDK agent has changed, an app needs two things in place beforehand: tracking turned on in its options, and a checkpoint UUID saved from the response stream. With both, the restore itself is a single call that takes the UUID, `rewind_files()` for Python apps or `rewindFiles()` for TypeScript apps. This sequence of enabling, capturing, and rewinding is the workflow for file checkpointing.